Security concerns, compliance and legal, and emergency support are example user intent categories for a Claude ticket router, each naming a kind of customer purpose.

- **Security concerns** includes data privacy inquiries, suspicious activity reports and security feature assistance.
- **Compliance and legal** includes regulatory compliance questions, terms of service inquiries and legal documentation requests.
- **Emergency support** includes critical system failures, urgent security issues and time-sensitive problems.